**Three user events in Claude Managed Agents have "tool" in the name. Cheat sheet for when each one applies?**

Each one answers a different situation in Claude Managed Agents (beta):

- `user.tool_confirmation` approves or denies a call when a permission policy requires confirmation. It covers agent tools, MCP tools and custom tools alike.
- `user.custom_tool_result` returns the response to a call to one of your own tools. Send it after an `agent.custom_tool_use` event, provided the call is allowed.
- `user.tool_result` supplies `agent_toolset` results, and it applies only to sessions with `self_hosted` environments, where your integration is responsible for those results. The SDK helpers and the CLI send it automatically.

The first carries a decision, and the other two carry tool output.